Amara is sketching the database tables for her Claude connector's automatic sign-in support. Her first draft has a single column for "who vouches for this customer's users", plus two separate code paths depending on whether that is the customer's login provider or Claude.

Enterprise Managed Auth, on Claude Team and Enterprise plans, suggests changes to both parts of her draft. Each customer workspace, meaning the customer's tenant in her product, trusts one or more issuers of identity assertions, the signed JWTs that Claude exchanges for access tokens. Her schema therefore needs room for several issuers per workspace. Each issuer is either identity provider-issued, where the customer's identity provider signs, or Claude-issued, where Claude signs. The token format and the exchange at the token endpoint are the same for both kinds, so she can drop the separate code paths.